Custom Skills and pre-built Agent Skills differ in who writes them, but they operate identically. Pre-built Skills come from Anthropic and cover PowerPoint, Excel, Word and PDF tasks, while custom Skills are ones you create. Once either kind is available in your environment, a supported model such as claude-sonnet-5 uses it automatically whenever it is relevant to the request.